**Do I have to use an Anthropic API key to run the Claude Code Base Action, or are there other ways to sign in?**

An API key is only one option. The Claude Code Base Action (`anthropics/claude-code-base-action`), the GitHub Action that runs Claude Code inside a workflow, supports three authentication routes. The default is the direct Anthropic API, which accepts either an API key or an OAuth token. The other two are Amazon Bedrock and Google Vertex AI, and both require OIDC authentication. That requirement has no alternative: Bedrock and Vertex use OIDC exclusively, so API keys and OAuth tokens belong to the direct Anthropic route.